The restart that ends email setup on a self-hosted Claude Managed Agents server fails any check that is running when it happens. On Docker Compose, the command is:

```bash
docker compose up -d --force-recreate cma-server
```

Run it with the same `COMPOSE_FILE` value or `-f` options that started the stack. The terminal must have no `ANTHROPIC_`, `CMA_`, `SSL_CERT_` or proxy variables set.